A contracts team with nothing more than file access can still use the core features of Anthropic's Commercial Counsel plugin, and any feature that lacks its connector drops to a manual alternative rather than failing silently. Teams that do want integrations have four kinds to choose from: Slack; document storage in Google Drive, SharePoint or Box; e-signature, DocuSign being the named example; and contract lifecycle management (CLM) systems like Ironclad or Agiloft. Claude lays this out during setup, following the `cold-start-interview` skill of `commercial-legal` in the GitHub repository anthropics/claude-for-legal.